**Q: My assumption is that constructing the agent workflow is the hardest part of a Claude Code modernization. True?**

Anthropic's guide "How to prepare for AI-driven code modernization projects" says otherwise: once the project's central knowledge base is in place, "building the modernization workflow is the easy part." That knowledge base consists of everything the workflow may need, placed on the file system or over MCP where Claude can reach it. It includes the target (the tech stack and behavior the modernized code must have), the certificate (the conditions a change must meet to be considered correct), the promotion policy (the path certified changes take into production), the codebase, documentation, and whatever data sources or tooling the certificate requires.